Someone cooking with a recipe app asks Claude how to brown onions, stirs for twenty minutes, and comes back with the next question. The app's developer turned on prompt caching in the Claude API, yet the long system prompt keeps getting paid for again after these pauses.

The pauses are the cause. Where gaps between calls run past five minutes, there are two fixes. One is the 1-hour TTL (time to live, or how long a cached prefix lasts). The other is a keep-alive, which keeps the cache warm through the gap. A twenty-minute wait at the stove falls within reach of the 1-hour TTL.

The same app also sends one meal suggestion at breakfast and another at dinner. The 1-hour TTL does nothing for those, because it doesn't reach calls that are hours apart.